**Which integration gets me public company financials?**

Need SEC filings and operating metrics for a set of listed companies, inside Claude. What do I use?

**Answer:** Use the Daloopa Connector in Claude for Financial Services. Connectors are the integrations that tie Claude directly to a financial data provider, and Daloopa is the one that carries company-level financial data. Its coverage spans 3,500+ public companies and includes SEC filings, financial statements and operational KPIs (key performance indicators). That matches both halves of your request: the filings themselves and the operating metrics. You can bring that data into your analysis without moving to a separate platform.